Noor, a graduate student who knows some JavaScript, wants to add her own filter to a generated page of survey charts and needs to find where filtering happens. The base template of the `/build-dashboard` skill, from the `data` plugin in Anthropic's anthropics/knowledge-work-plugins repository, embeds its records in a `const DATA` array and passes them to a `Dashboard` class that keeps `rawData`, `filteredData` and `charts`. The `init()` method draws the page once. Her condition belongs in `applyFilters()`, which rebuilds `filteredData` from `rawData` and then refreshes the KPI (headline number) cards, charts and table:

```javascript
const DATA = [];

class Dashboard {
    constructor(data) {
        this.rawData = data;
        this.filteredData = data;
        this.charts = {};
        this.init();
    }

    init() {
        this.setupFilters();
        this.renderKPIs();
        this.renderCharts();
        this.renderTable();
    }

    applyFilters() {
        this.filteredData = this.rawData.filter(row => {
            return true; // placeholder
        });
        this.renderKPIs();
        this.updateCharts();
        this.renderTable();
    }
}

const dashboard = new Dashboard(DATA);
```

Charts are created by `renderCharts()` and refreshed by `updateCharts()`.